A missing attribute or method is a real possibility with `edgartools`, since the package's API changes over time. An agent that hits one can examine the object with `dir(obj)` or `help(obj)`, or switch to targeted searches of `filing.text()`, the filing's plain text, and mention that fallback in its output. Requests to EDGAR should stay limited to what the task needs, and the library caches everything for the session. This guidance appears under "Be defensive" and "Be polite to EDGAR" in the Research Desk workshop's `edgartools-sec-data` skill.